**Which folder the `/resume` list covers on an SSH host**

The `/resume` list in a Claude Desktop SSH remote session covers the real path of the folder that the user picked, plus that folder's Claude Code worktrees. A session saved for any other folder is left out, even when that folder is a subfolder of the one picked. When the list has nothing to show, it reads `No Claude Code sessions found in this folder on the host.`